**What exactly counts as an "update" when I filter Safety Cases with `updated_at[gte]`?** *Trying to work out what my sync will and won't catch.*

Three events count. When you list Safety Cases through the Safety Cases API (beta, part of the Compliance API) with `updated_at[gte]`, you get those that opened, closed, or received a Safety Notice (a message from Anthropic) since the time you send. That makes it the right filter for incremental polling.

A filter on `created_at` catches less. Suppose you read a Safety Case on Monday, it gets a Safety Notice on Friday, and it closes over the weekend. A `created_at` filter misses both later events. It isn't dependable even for discovery alone, since it can miss a new Safety Case as well.